`[verify-pinpoint]` is a citation tag in the marketing-claims-review skill, part of the product-legal plugin in Anthropic's claude-for-legal repository. It is applied to pinpoint citations that come from model knowledge, meaning references as precise as specific subsection letters, CFR subpart references and case paragraph numbers. The skill says these carry the highest fabrication risk, so anything with this tag should always be verified against a primary source.